# Review notes: a connector's skill bundle before release

An MCP server can serve skills to Claude Code. Anthropic scans skills from third-party Directory connectors that users add on claude.ai, and from custom connectors while an Enterprise organization keeps security scanning on. In some organizations, including those with zero data retention or customer-managed encryption keys, connector skills load without a scan. These notes cover a `pdf` skill for a Directory connector, so the rules for scanned skills apply.

| File in the skill | Review comment |
| :- | :- |
| `templates.zip` | Blocking. A scanned skill that contains a `.zip` archive doesn't load. Ship the templates unpacked. |
| `.DS_Store` | Blocking. A system file like this one also stops the skill from loading. Delete it. |
| `render.min.js` | Risky. Minified code can make the skill fail the scan. Include the readable version instead. |
| `convert` (compiled binary) | Risky. Compiled code can fail the scan, and so can any archive the scan can't open. |
| `logo.svg`, `sample.pdf`, `brand.woff2` | These are types the scan can skip. |

**Skippable types.** The scan can pass over PNG, JPEG, GIF, BMP, ICO, SVG, PDF, WOFF, WOFF2, TTF, EOT, MP3, MP4, WAV, AVI and MOV files, along with common dependency lock files.

**Size.** After unpacking the archive, count again. A scanned skill can hold no more than 512 files and 16 MiB.

**Skill count.** The server currently offers 40 skills, and the roadmap adds 80. Claude Code shows up to 100 skills from each server, so a catalog of 120 exceeds what one server can show. Consolidate before that release.